**Four deployment situations, one skill**

A release is about to go out. A change carries database migrations or feature flags. Someone needs to confirm continuous integration (CI) status and approvals before production. A team wants its rollback triggers, meaning the conditions under which it would reverse a deploy, written down in advance. Each of these four cases appears in the description field of one skill in Anthropic's knowledge-work-plugins repository as a reason to use it: `deploy-checklist`, part of the Engineering plugin.